**I heard the Case bucket is optional on Claude Platform. Is that true with no exceptions?**

*I'd like to skip it and just use the API for Enterprise Frontier Safeguards.*

There's one exception: user profiles. If you send messages with a user profile, the workspace needs a Case bucket, and without one you get no Safety Cases for those messages. A Case bucket is the bucket in your own cloud account where Anthropic writes readable Safety Cases and Transcripts. Outside that requirement, it's optional on Claude Platform. If you skip it, keep the Compliance API on, because a workspace with no Case bucket gets no Safety Cases while the Compliance API is off. Enterprise Frontier Safeguards and the Safety Cases API are in beta.